On Monday, a graduate student named Ilse sent her study group a link to a Claude conversation about regression diagnostics. On Wednesday she returned to the same chat and worked through three more problems. A classmate then wrote to say the new problems weren't showing up and asked whether the link was broken.

The link is working as designed. A public link to a Claude chat, available on Free, Pro, Max, and Ultra plans, shares a snapshot: the conversation as it stood at the moment it was shared. Messages sent after that point stay private unless the person who shared the chat updates the snapshot.

If Ilse wants the group to see Wednesday's work, she needs to update the snapshot. If she leaves it alone, her classmates keep seeing Monday's version while her later messages remain private.